**Q: My understanding is that the claude-for-legal conduct rules only ban public harassment, so private messages fall outside them. Have I got that right?**

No. The Code of Conduct in Anthropic's anthropics/claude-for-legal GitHub repository lists "Public or private harassment" as unacceptable, so private harassment is named directly. Its full list of unacceptable behavior has five items:

- Harassment, intimidation or discrimination in any form.
- Trolling, insulting or derogatory comments, and personal or political attacks.
- Public or private harassment.
- Publishing others' private information without explicit permission.
- Other conduct that could reasonably be considered inappropriate in a professional setting.

That last item is open-ended, which means conduct can be unacceptable without appearing by name in the first four.